Before clearing her inbox from the Home Screen, Rosa, a property manager, wants to know whether the buttons on her email widget only tidy the display or alter the mailbox itself. Claude for iOS made the widget in a chat, and it uses her email as a connected app (a connector).

The sheet where she taps "Allow" in the Claude app tells her. If it says "Can read and make changes," tapping a button in the widget can change things in the connected app, such as archiving an email.

Claude can check a widget's actions for safety. Those checks count toward Rosa's usage limits, which she keeps in mind on days with many messages to archive. Custom widgets are in beta on the Pro, Max, and Ultra plans.